**Denying instead of prompting in a Claude Code subagent**

Some custom subagents in Claude Code should not stop to show a permission prompt, and should have such calls refused automatically. Most previously allowed calls should keep running. That combination is the `dontAsk` permission mode, requested in the subagent's frontmatter:

```yaml
permissionMode: dontAsk
```

The denial is not absolute, since some calls that would have prompted can be approved by a mod you installed. Whether Claude Code honors the setting also depends on the permission mode of the main conversation.